Noor, a data analyst who codes on the side, pastes `http://localhost:3000/mcp` into the Claude desktop app as the address of her MCP server. The server answers `curl` perfectly, and the app runs on the same laptop, so she can't see why Claude fails to reach it.

When an MCP server is added by its URL, on claude.ai or in the Claude desktop app, Claude connects to it from Anthropic's infrastructure over the internet. A `localhost` address isn't reachable that way, even from the desktop app on the machine running the server.

Noor needs an address that works over the internet. She can give the server a public HTTPS URL, or expose it through a tunnel while she iterates, and then add that URL as a custom connector. The quickstart server as written lets anyone who can reach it call its tools, so it needs authentication before she hosts it for others.